`POST /v1/organizations/users/{user_id}/sign_out` is the Claude Admin API call that signs a member of a Claude Enterprise organization out of Claude. The `{user_id}` part of the path identifies the member.

```
POST /v1/organizations/users/{user_id}/sign_out
```

Because the endpoint is in beta, as announced on Nov 5, 2026, requests need the `admin-user-sign-out-2026-10-08` header.